`cmek_key_disabled` and `cmek_key_network_blocked` are Plugins API error codes, both sent with status `400`, for Claude Enterprise organizations that use a customer-managed encryption key. Either code means the organization's key is unavailable. While that lasts, archive downloads, plugin creates, version creates and served-version changes return one of the two codes. Restoring the key clears the errors.